**Q: What are the Go signatures for creating, fetching and editing an external key?**

The Anthropic Go SDK puts all three on the beta service `client.Beta.Organization.ExternalKeys`, and each returns `*anthropic.BetaExternalKey` along with an error.

`New` takes an `anthropic.BetaOrganizationExternalKeyNewParams` and sends POST /v1/organizations/external_keys. `Get` takes only the external key's ID and sends GET /v1/organizations/external_keys/{external_key_id}. `Update` takes the ID plus an `anthropic.BetaOrganizationExternalKeyUpdateParams` and sends POST to that same per-key path. A `context.Context` is the first argument in every case.

```go
// newBody: anthropic.BetaOrganizationExternalKeyNewParams
key, err := client.Beta.Organization.ExternalKeys.New(ctx, newBody)

key, err = client.Beta.Organization.ExternalKeys.Get(ctx, externalKeyID)

// updateBody: anthropic.BetaOrganizationExternalKeyUpdateParams
key, err = client.Beta.Organization.ExternalKeys.Update(ctx, externalKeyID, updateBody)
```